**Q: How do we undo the Claude Desktop move to Claude Enterprise and put everyone back on our cloud provider?**

Restore the configuration you had before the migration. That includes Claude Code's managed settings, which are separate from Claude Desktop's policy or profile and may have been edited during the move.

If you chose the option that let users switch between the cloud provider and Claude Enterprise at sign-in, also set two keys in the policy or profile: `deploymentMode` to `3p`, and `disableDeploymentModeChooser` to `true`. Claude Desktop then opens with your cloud provider for everyone.

The migration never changes or deletes the cloud provider app's data. Anything users did in Claude Enterprise stays there, though, and won't show up in the cloud provider setup.